**Q: I put two tools under `configs` with `enabled: true`, expecting Claude to get only those two. The others are still enabled. What did I miss?**

The default is still on. In the Messages API's MCP connector (beta), `enabled` is `true` unless something says otherwise, so enabling two tools in `configs` restricts nothing. An allowlist needs both halves in the `mcp_toolset`, the `tools` entry for that MCP server: turn everything off in `default_config`, then turn on the tools you want in `configs`.

```json
{
  "type": "mcp_toolset",
  "mcp_server_name": "google-calendar-mcp",
  "default_config": { "enabled": false },
  "configs": {
    "search_events": { "enabled": true },
    "create_event": { "enabled": true }
  }
}
```

Per-tool settings override `default_config`, so `search_events` and `create_event` are enabled and the server's other tools are disabled.